**Counting keys for staging and production**

Staging and production each have their own workspace at a company that builds a recipe-scaling assistant. The developer's to-do list says "create one encryption key per environment, plus one per future environment," and she wonders whether the list must keep growing.

It doesn't have to. With customer-managed encryption keys (CMEK), her own key wraps the data keys that Anthropic uses to encrypt stored data. On Claude Platform, a key protects a workspace, and one key can serve several workspaces, so staging and production can use the same key.

The workspace-level scope also applies on Claude Platform on AWS and on Claude Models on Google Cloud (Anthropic managed). Claude Enterprise differs: there a key protects the whole organization. Which data a key protects depends on the product too, so she should confirm that coverage for the product she uses.